The seven-tier access ladder is the decision order that the custom-connector skill in Anthropic's Claude for Manufacturing plugin uses to choose how to reach a plant's system. The plugin lives in the GitHub repository anthropics/claude-plugins-official. From top to bottom, the tiers are: (1) a vendor-native or hosted MCP (Model Context Protocol) server that already exists, (2) a community or third-party MCP, (3) a documented API with a scoped custom MCP wrapper, (4) a read-only database view or replica, (5) a Zapier or iPaaS bridge, (6) screen-level automation, known as RPA, and (7) a scheduled export contract.